**Q: A coworker told me that Anthropic's claude-code-playground repo keeps hooks, `CLAUDE.md` files and settings in separate folders, and that the `CLAUDE.md` files are real ones. Is that right?**

Your coworker is right on both counts. In the GitHub repository anthropics/claude-code-playground, `claude-code/hooks/` holds Claude Code hook examples, `claude-code/claude-md/` holds real `CLAUDE.md` files with commentary, and `claude-code/settings/` holds `settings.json` examples. All three sit under the `claude-code/` directory, which shows how people on the Anthropic DevRel team actually configure Claude Code and gives each kind of setup its own subdirectory. The README for that directory describes the entries as personal setups shared as-is, not recommendations, and the repository as a whole is not an official Anthropic product.